"AI Fluency: Framework and foundations," a course on Claude Academy, is meant for people at any stage of AI expertise. Its stated goal is to make AI Fluency, the subject of collaborating with AI effectively, efficiently, ethically, and safely, both accessible and useful to everyone. The course seeks to help people deal with AI effectively and responsibly, which goes further than knowing "cool prompts."